Java's `.usage().cacheReadInputTokens()` returns the number of tokens that a Claude API request had served from the prompt cache. The other Claude SDKs expose the same count under their own naming conventions:

| SDK language | Access |
|---|---|
| Java | `.usage().cacheReadInputTokens()` |
| PHP | `$message->usage->cacheReadInputTokens` |
| Go, C# | `resp.Usage.CacheReadInputTokens` |
| Python, TypeScript, Ruby, Rust | `response.usage.cache_read_input_tokens` |

PHP and Java share the camelCase name, but Java calls it as a method while PHP reads it as a property.